**After upgrading Claude Code, our CI job running `claude -p` stopped sending metrics to the collector. No error, no warning. What changed?**

Check where your OpenTelemetry variables are defined. Claude Code v2.1.282 or later ignores variables such as `CLAUDE_CODE_ENABLE_TELEMETRY` and `OTEL_EXPORTER_OTLP_ENDPOINT` when they come from the `env` block of project or local settings. A local interactive session shows a startup notice about this, but a non-interactive `-p` run and an Agent SDK session show none. After upgrading, confirm that the collector still receives data.

If it doesn't, move the variables to user settings, managed settings, the job's environment, or a file you pass with `--settings`. With the variables in the `env` block of a file named `telemetry.json`, the job would run:

```bash
claude --settings ./telemetry.json -p "Run the tests"
```